If a Claude Code plugin has trouble with message delivery on a WebSocket link to a Model Context Protocol (MCP) server, the remedies are acknowledgment of messages, handling for messages that come out of order, and a buffer while disconnected. If the link itself keeps dropping, add reconnection logic, then check the network's stability, the server's WebSocket support and the firewall settings. Both checklists come from the plugin-dev toolkit's server types reference.